**Passing a start time to a GET report with curl**

Since the Claude API's legacy per-user token report is a GET endpoint, its start time travels as a query parameter. Anthropic's example combines curl's `-G` flag with one `-d` argument that holds an RFC 3339 timestamp including a timezone:

```bash
curl -G https://api.anthropic.com/v1/organizations/analytics/user_usage_report \
    -H 'anthropic-version: 2026-10-21' \
    -H "Authorization: Bearer $ANTHROPIC_API_KEY" \
    -d 'starting_at=2026-09-01T00:00:00Z'
```

That single parameter is `starting_at`. Get Per-User Token Usage, open to Claude Enterprise organizations with a `read:analytics` key, requires it to be `2026-01-01T00:00:00Z` or later and, for a first page, within 456 UTC days before today.